**Registering Claude Desktop at the identity provider for bootstrap sign-in**

For users to sign in through a browser and reach an organization's bootstrap server (its HTTPS endpoint for per-user configuration), the identity provider needs an app registration for the desktop app. Register it as a public client that uses PKCE. The registration has an OAuth client ID, and Claude Desktop requires that value as a string. It goes in the `clientId` attribute of `bootstrapOidc`, the OpenID Connect key available since version 1.10628.0 in an MDM profile or the local configuration file.